**Seeing all of Claude's Slack tasks and network calls in one place**

An Owner who wants an organization-wide record of what Claude Tag is doing can get one list that covers scheduled tasks, one-time tasks and all network calls made using Agent Identity. Access to this list is limited to Owners, so other roles cannot open it. The list is the Activity page, reached through **Organization settings > Claude Tag > Activity**. Claude Tag brings @Claude into Slack and is a beta feature of the Team and Enterprise plans.